The cache read rate in prompt caching varies by Claude model and is stated as a share of that model's base input price.

| Rate | Models |
| :---- | :---- |
| 2.5% | Claude Fable 5.1, Claude Fable 5.2, Claude Mythos 5.1, Claude Mythos 5.2 |
| 5% | Claude Sonnet 5.5, Claude Sonnet 5.6, Claude Opus 5.5, Claude Opus 5.6 |
| 10% | General rate for other models |